To find out which tool calls were refused during a run of the TypeScript Agent SDK, read the `permission_denials` array on the result message. Every entry has three required fields: the strings `tool_name` and `tool_use_id`, and `tool_input`, typed `Record<string, unknown>`. From Agent SDK v0.3.337, an entry may also carry the optional `auto_mode_unchecked`. The package `@anthropic-ai/claude-agent-sdk` calls this entry shape `SDKPermissionDenial`.

```typescript
// result is the run's result message
for (const denial of result.permission_denials) {
  console.log(denial.tool_name, denial.tool_use_id, denial.tool_input);
}
```